**We're closing the month and our books don't seem to match what's on-chain. Am I right that TRES Finance's Ledger Reconciliation handles both the sign-off and that comparison?**

Yes. The report catalog of the tres-report-advisor skill, in the TRES Finance plugin for Claude Code, lists both uses for Ledger Reconciliation: month-end close sign-off relies on the pass/fail result on the Summary tab, and on-chain vs. book discrepancies are examined on the Historical tabs. The report also serves roll-forward validation, slippage investigation and a full-package deliverable for auditors. Three related reports are named alongside it. Asset Roll Forward is the simpler quantity check, Cost Basis Roll Forward is the cost basis version, and Asset Balances Archives provides point-in-time snapshots.